**Reducing approvals in Cowork with the HIPAA configuration applied**

Fewer approval prompts in Cowork are possible under the HIPAA configuration, the Claude Enterprise setting that extends Anthropic's Business Associate Agreement (BAA) to local Cowork and Claude Code sessions, but only through one of Cowork's two reduced-approval modes. The mode named "Skip all approvals" cannot be used. The usable one is "Automatically approve", which the BAA covers for protected health information (PHI). It is off by default, so an Owner must enable it under Organization settings > Capabilities.